**Asking for only the newest event to spot a finished sync**

One event per request is enough to tell whether output copying has ended on a self-hosted Claude Managed Agents server. Sort the session's events newest first with `order="desc"`, keep one with `limit=1`, and restrict the types to `user.tool_result` plus the sync event. Getting the last tool result back means you ask again. Since nothing is sent for a turn whose outputs didn't change, stop after a deadline such as 5 minutes. The result you are waiting for, a preview event needing the `self-hosted-files-2026-12-09` beta, is `session.files_synced`.